Claude's text editor tool, available through the Claude API, covers five file operations. It can view the contents of a file or a directory, view a specific range of lines within a file, replace text in a file, create a new file, and insert text at a specific line in a file. Claude requests these operations through the tool's built-in schema, and code written by the developer carries each one out.